**Users updating past the build that IT ships**

Owen's desktop team packages Claude Code and delivers it through the company's own software portal. They switched off background updates, yet several engineers are on newer versions because they ran the update command themselves.

The team used `DISABLE_AUTOUPDATER`, which turns off background updates and leaves the manual commands working. The variable that fits their case is `DISABLE_UPDATES`. Set in place of `DISABLE_AUTOUPDATER`, it additionally blocks `claude update` and `claude install`, the two commands that background-only disabling leaves open.

`DISABLE_UPDATES` is intended for organizations that distribute Claude Code through their own channels and need users to remain on the version they provide. For someone who only wants to stop automatic downloads and still update by hand, `DISABLE_AUTOUPDATER` set to `"1"` is the right choice.